A backend engineer building a refund-review agent keeps hitting the same bug: her loop searches the model's prose for words like "approved" to decide when the work is finished, and it often guesses wrong.

One design worth studying is the claims adjuster agent in the Claude Cookbook guide "Cost Optimization on the Claude API", built for the fictional auto insurer Acme Insurance. It separates gathering information from deciding. The agent has eight investigation actions that it calls via tools, such as pulling the claim, the policy, the fraud score, the repair estimate and the photos. It also has four terminal verdicts, the final outcomes that the agent loop watches for:

- `approve_claim`
- `deny_claim`
- `route_to_supervisor`
- `refer_to_siu`

Following that pattern, she would keep her lookup tools distinct, define a short named set of final outcomes, and have her loop watch for those names.